**We take payments on the web and in a React Native app, with no card readers at all. Am I right that the SumUp plugin for Claude still has material for us?**

You are. The SumUp plugin for Claude bundles reference documentation for SumUp's online payment options as well as its terminal ones. The online options named in the plugin's marketplace listing are the Checkout Widget, the Checkouts API, the React Native SDK, the Swift Checkout SDK, webhooks and alternative payment methods. The React Native SDK is the entry that matches your app by name. For the website, the listing offers the sample prompt "Add SumUp online checkout to my e-commerce site", and the plugin's decision framework is there to help choose among the paths.